While drafting an internal wiki note, Lucía writes that turning off saved secrets on the self-hosted Agent Proxy for Claude Code means "no credential values leave our side anymore." A colleague asks her to double-check that sentence.

It overstates what `SELF_HOSTED_AGENT_PROXY_ACCEPT_INLINE_SECRETS` set to `false` does. The setting makes requests through that proxy get refused when they need secrets or tokens from credentials saved in the organization's settings. Two things stay the same. Anthropic still stores what people save in those settings. And by default, the proxy's checks still carry the values held in sessions' own requests, such as cookies, API keys in headers other than `Authorization`, and tokens in query strings. Lucía rewrites the note to describe the setting as refusing saved secrets at the proxy and lists both exceptions.